After walking through a house with her buyers, Renata has a list of things they want the seller to fix. Her brokerage keeps a standard document for asking, and she would like to prepare it from Claude for the deal she tracks in TurboOffice.

The Turbooffice plugin for Claude includes a skill called forms for this kind of paper. It handles a form from the brokerage's library that no other skill in the plugin composes. A repair request is one such form. The others named for the skill are a disclosure, an addendum, a touring or agency agreement, and the brokerage's own form. Renata can ask Claude for the repair request on her buyers' deal. Sending the paper out for signatures is one of the actions that wait for her approval.